**Finding the plan after a plan-mode run (Claude Agent SDK, Python)**

Plan mode, turned on with `permission_mode="plan"`, tells an agent built on the Claude Agent SDK to analyze a task and lay out steps without carrying them out. A headless program then has to find the plan so that someone can review it. The Claude Cookbook "chief of staff agent" notebook, published September 12, 2025 and configured with `claude-opus-5-5`, does not assume that the plan arrives in one fixed place. An agent can output it as direct text, through the Write tool, or in Claude's internal plan directory, so the notebook has a Python helper for each: `extract_plan_from_messages`, `extract_plan_from_write_tool` and `extract_plan_from_claude_dir`.

All three follow the same two-step rule. They first search for text between `<plan>` and `</plan>` tags, using `extract_plan_from_xml`, which accepts a match only when it is longer than 200 characters by default. Without a tagged plan, they accept the raw content if it is longer than `min_fallback_length`, which defaults to 500 characters. Anything shorter produces `(None, None)`.

```python
def extract_plan_from_xml(text: str | None, min_length: int = 200) -> str | None:
    if not text:
        return None
    match = re.search(r"<plan>(.*?)</plan>", text, re.DOTALL)
    if match:
        extracted = match.group(1).strip()
        if len(extracted) > min_length:
            return extracted
    return None

def extract_plan_from_messages(
    plan_content: list[str], min_fallback_length: int = 500
) -> tuple[str | None, str | None]:
    combined_text = "\n\n".join(plan_content)
    plan = extract_plan_from_xml(combined_text)
    if plan:
        return plan, "message stream"
    if len(combined_text.strip()) > min_fallback_length:
        return combined_text.strip(), "full message content (fallback)"
    return None, None
```

The return value is always a pair, `(plan_text, source_description)`. The second item tells the caller where the plan came from and whether it was tagged. A tagged plan in the stream is labeled "message stream", untagged stream text is "full message content (fallback)", and the Write helper uses "Write tool capture" or "Write tool capture (no XML tags)".